**Bug write-up: clicks that missed after a zoom**

**What we saw.** Our TypeScript agent drives a desktop with Claude Sonnet 5.6 and the Claude API's computer toolset, `computer_toolset_20260801`. Clicks landed correctly until the model called `zoom`. After that, the next `left_click` hit the wrong spot.

**Where we looked.** Computer use is a client-side tool. Anthropic processes screenshots and action requests in real time, without hosting the environment or retaining the data, and our application supplies the desktop and executes each action. The translation from a requested coordinate to a real click therefore lives in our own code.

**First surprise.** Nobody on the team had asked for `zoom`. The toolset consists of 17 member tools, and every one of them, `zoom` included, is enabled unless the request turns it off.

**Cause.** Our executor treated coordinates that followed a zoom as positions inside the zoomed image and converted them. The toolset doesn't work that way. Coordinates are in the pixel space of the full screenshots that the application returns, and they stay in that space after a `zoom`.

**Fix.** We deleted the conversion. We also added a check that each screenshot already fits the model's image limits before we return it, as the toolset requires.

**Alternative we rejected.** The optional `configs` map can disable the member entirely:

```json
{"type": "computer_toolset_20260801", "configs": {"zoom": {"enabled": false}}}
```

That would have hidden the symptom. We kept `zoom` on, since the corrected executor handles it.